**Q: I have a lot of MCP tools configured and their descriptions eat context. I assume tool search in Claude Code is something I have to opt into?**

It was made the default. Claude Code 2.1.7 enabled MCP tool search auto mode for all users. When MCP tool descriptions exceed 10% of the context window, they are automatically deferred and discovered via the MCPSearch tool instead of being loaded upfront. This reduces context usage for users with many MCP tools configured, which is your situation.

The manual step is opting out. To disable the behavior, add `MCPSearch` to `disallowedTools` in your settings.